**`send_query()` and the `research_agent/agent.py` module**

`research_agent/agent.py` is the reusable module in which the Claude Cookbook packages its research agent, built with the Claude Agent SDK for Python. `send_query()` is the module's main entry point for research queries, and it can be used in any Python script:

```python
from research_agent.agent import send_query

result = await send_query("What is the Claude Code SDK? Only do one websearch and be concise")
```

The module takes care of three things automatically: it displays activity during execution, resets context for new conversations, and renders the final response as styled HTML.